An event-ticketing team has a staging copy of its self-hosted Claude Managed Agents server on an office machine, reachable at `http://cma-staging.example.com`. A developer wants to sign in to it from her laptop with her company account.

That address doesn't qualify for `cma-server-admin login`, the command that signs a developer in through the identity provider. The server URL given to it must use `https://`. Plain `http://` is allowed only for three hosts: `localhost`, `127.0.0.1`, and `::1`.

```bash
# Allowed: HTTPS
./cma-server-admin login https://cma.example.com

# Allowed: HTTP to one of the three local hosts
./cma-server-admin login http://localhost
```

To log in from her laptop to the office machine, she needs the staging server to have an `https://` URL. Whichever URL she logs in with is also the value she later gives to `ANTHROPIC_BASE_URL`.